A university IT developer maintains a wiki page describing how Claude Enterprise is configured: roles, groups, settings, plugins and connectors. It is typed up by hand and goes stale quickly, so he wants a job that regenerates it.

A single Compliance API scope gathers this information. On an Enterprise Admin API key, where scopes are named permissions, `read:compliance_org_data` reads organization metadata (names, types, roles and groups), effective settings and security posture.

It also reaches two other APIs. A key with it can call every Plugins API `GET` endpoint and every Connectors API `GET` endpoint, the latter in beta. The plugin and connector parts of the page can be filled through those calls without adding more scopes. Members' chats aren't among its listed records; those come under `read:compliance_user_data`. The job depends on the Compliance API being on, since its scopes work only then.